**`McpServerProvenance` (TypeScript Agent SDK)**

`McpServerProvenance` identifies the MCP server that serves an `mcp__*` tool and records where that server's definition came from. The type, and every field that carries it, requires Agent SDK v0.3.274 or later.

```typescript
type McpServerProvenance = {
  name: string;
  source: string;
  built_in?: true;
};
```

`name` is the name the server is registered under, identical to the value `mcpServerStatus()` reports for that server. `source` gives the origin of the server's definition. `built_in` is optional and has its own minimum version, Agent SDK v0.3.337.